Customizable base prompts were planned in the Claude Code GitHub Action roadmap as a way to give users full control over Claude's initial context. The roadmap named these template variables as examples:

```
$PR_COMMENTS
$PR_FILES
```

Under this plan for `v1.0`, users could replace the action's default prompt entirely while still accessing key contextual data. The item appears without strikethrough in ROADMAP.md of anthropics/claude-code-action.